**Q: My Claude artifact has no "Share" button. I only see "Publish." Is something broken?**

Nothing is broken. You're looking at a legacy artifact, made in a chat. Legacy artifacts show "Publish" or "Share & copy link" in place of "Share," and those are the controls you use to share them. "Publish" is offered on Free, Pro, Max and Ultra plans, and "Share & copy link" on Team and Enterprise plans.

A second group of artifacts also works differently. Live artifacts, meaning Claude Cowork artifacts made before August 19, 2026, follow their own sharing rules rather than the standard ones.